To test a new cost dashboard for a hotel group, a developer needs a small case with a known right answer. Take a claude.ai project whose `cost_code` tag is set to `CC-4410` and that costs $200 USD. Add a chat outside the project, carrying the same tag, that costs $50 USD.

Two Usage and Cost Analytics API reports treat this case differently. A report with chat and session tags, the labels placed on chats and sessions outside projects, counts both pieces and gives `CC-4410` a total of $250 USD. A report by project tag gives `CC-4410` only $200 USD and lists the remaining cost with no value.

A dashboard that displays $200 for the code is therefore counting project tags alone. The report that reaches $250 is in beta, for eligible Claude Enterprise organizations, with the beta header `analytics-usage-cost-2026-08-24`.